# Worked Example: Three MCP Connections Across a Version Boundary

A team runs Model Context Protocol (MCP) software from both sides of SEP-2575, "Make MCP Stateless" (created 2025-06-18, Final), the proposal that removes the `initialize` handshake. "Old" below means the protocol version prior to that proposal, and "new" means a version after it. The traces follow the proposal as accepted, and the current MCP specification carries the authoritative rules.

Server A speaks both versions. SEP-2575 allows this: a server **MAY** go on implementing `initialize` for legacy clients and expose stateless RPCs such as `server/discover` for updated clients. Server B speaks only the old version.

**Connection 1: old-only client to Server A.** The client opens with initialization. Server A supports the old version and returns the initialization response per spec. The rest of the exchange uses the old version.

**Connection 2: dual-version client to Server B over HTTP.** The client tries a new-version request, `tools/list` with the MCP Protocol Version header. Server B answers `400 Bad Request` (or `Unsupported protocol version`). The client drops to the old version and performs initialization for future requests.

**Connection 3: dual-version client to Server B over STDIO.** The client begins by probing. It sends `server/discover` with the MCP Protocol Version `_meta` field holding its preferred new version. A reply of `Method not found` or `Unsupported protocol version` sends the client back to its legacy version, and it carries out the `initialize` handshake.

If the third client had reached Server A, and the two shared a new-style version, the client would have used the discovered version for all subsequent requests.